A request such as "debug why my computed column returns empty results" needs no slash command; it is written in ordinary language. The same goes for "set up a video search table with embedding indexes" and "design a RAG pipeline for PDF documents" (RAG is retrieval-augmented generation). These are the sample requests that the Claude marketplace listing offers for getting guidance from the built-in agents of the Pixeltable plugin.